# Troubleshooting Recurring Competitor Audits in Claude Cowork

These entries cover heuristic audits, in which Claude scores competitor screens kept in a working folder on your computer. `/heuristic-audit` is a custom skill that you saved from such a task.

**The Monday scheduled task couldn't reach the teardown folder.**
A scheduled task can use a folder on your computer only while the computer is on and awake and the Claude desktop app is open. Leave it in that state for the scheduled time, for example 10am on Mondays. If no task exists yet, ask Claude to set one up or open Scheduled in the sidebar. A typical task checks for new screenshots, re-runs `/heuristic-audit`, updates the scorecard and flags each heuristic where a competitor overtook you.

**The draft doesn't read like your team's documents.**
Place an example you like in the working folder. Claude matches its structure and voice.

**It's unclear where to start reviewing.**
Add "flag anything you're not confident about" to the prompt, then look at the flagged items first.

**You set up the rubric and context again for every teardown.**
Regular teardowns call for a project created from the working folder, which keeps the rubric and memory attached.

**Designers and PMs score the same competitor differently.**
Share your `/heuristic-audit` skill with them. It holds the rubric, the severity scale and the steal/avoid framing, so everyone scores by the same method and the quarterly review compares like with like.